**Keeping the current plugin version while an update is scanned**

A member who owns a plugin may stay on the existing version while a newer one is held for its content scan. This holding behavior became possible on January 7, 2027. In Claude Platform's release news, it is the change that lets Git-synced updates to member-owned plugins wait for their content scan.